**Tracing changes to an MCP charter**

To see how the charter of a Model Context Protocol (MCP) working group or interest group has changed, read the record kept inside the charter itself. Each change needs approval from Core Maintainers, and three roles can put one forward: a working group's Lead, an interest group's Facilitator, or a Core Maintainer. The place where these amendments are written down is the charter's Changelog.